**Q: Is refreshing a cached prompt on the Claude API billed as a separate line from reading it?**

No. Claude's model pricing covers both with one rate, called "cache hits and refreshes". It applies when a prompt prefix is read from the prompt cache, and that same read refreshes the prefix.

Putting a prefix into the cache is what gets priced separately, and there are two rates for it. "5m cache writes" is the charge for writing a prompt prefix to the 5-minute prompt cache, and "1h cache writes" is the charge for writing one to the 1-hour prompt cache.

On Claude Sonnet 4.6, for instance, the three rates per million tokens are $3.75 for a 5-minute write, $6 for a 1-hour write, and $0.30 for a hit or refresh. Other models have different figures.